A published grant-writing tool works for customers, yet its own founder can't complete a demo: the Claude approval page offers no organization, and the button back to the app yields `access_denied`.

Linked billing, in beta within Claude Platform OAuth, returns that error when a person clicks **Cancel** on an approval screen, or returns from a page with no organization to offer. The page is empty when:

- the person has neither the Admin nor the Billing role in any Claude organization
- the app is live and the person's only organization is the one that owns it
- the user profile the app sent is linked to an organization the person can't approve for, which may produce `user_profile_already_linked` instead
- the person's only organizations are of a kind that can't link

The founder belongs only to the organization that owns the live app, so the second case applies.